The Organization Admin role gains one ability when an organization accepts the Enterprise Frontier Safeguards (EFS) terms: turning off Anthropic Human Review. This holds for the EFS beta on Claude Platform on AWS. The ability matters during setup, because customer-owned storage, meaning your own bucket, needs Anthropic Human Review off. With it off, people at your organization must review Safety Cases.